**Orla in the Claude marketplace**

Orla is a bookkeeping service, found at orla.finance, for people and small businesses whose money lives in more than one place. Its books cover banks, cards, cash, crypto wallets and exchanges, invoices going out and bills coming in. A free Orla account is enough to connect those books to Claude.

The link between the two is a connector listed in the Claude marketplace. It opens a user's Orla books to Claude for reading and light bookkeeping, and for nothing else. The listing sums up its scope as accounts and balances, transactions, budgets, net worth and who owes whom, and describes its role in two short sentences: "It records and sorts. It cannot move money."

Orla states the reading rule as "It reads what you can read." According to the listing, that covers:

- accounts and balances across every rail
- transactions, with their dates and payees
- the user's categories
- budgets, together with what has been spent against them
- what the space is worth right now
- shared expenses and who owes whom
- the queue of payments waiting for a human signature

One further kind of record comes with a condition. The connector can read open fraud findings on the people a user pays, but only for business spaces that have counterparty monitoring. A counterparty is the other party in a payment, here the person or business being paid. A space that does not meet both conditions, being a business space and having that monitoring, falls outside this part of the connector's reading.